`SELF_HOSTED_AGENT_PROXY_ACCEPT_INLINE_SECRETS` is an environment variable of Claude Code's self-hosted Agent Proxy. It controls whether the proxy accepts the secrets and tokens that Anthropic sends from credentials saved in your organization's settings. By default the proxy accepts them. To refuse them, set the variable to `false` in the proxy's environment:

```
SELF_HOSTED_AGENT_PROXY_ACCEPT_INLINE_SECRETS=false
```

The setting changes what passes through the proxy, and Anthropic still stores whatever you save in your organization's settings.